`ccr_agent_proxy_profile_bound` appears in the Compliance API activity feed when a Claude Code agent proxy profile, a named and reusable bundle of access policy, is bound to a scope. The binding applies the profile's policy to Claude Code sessions in that scope. `profile_id` names the profile, for example "capp_01HX...", and `scope_id` identifies the scope. `scope_kind` gives the kind of scope and takes one of four values: "organization", "environment", "account", or "agent".